**Q: My understanding is that CRED got faster with Claude Code and its test coverage went up as well. Is that correct?**

Yes, both happened, according to Anthropic's customer story on CRED, the Indian fintech platform. On speed, the CRED team reported: "Our execution speed has improved by 2x, allowing us to deliver features and fixes faster." On quality, CRED achieved a 10% increase in test coverage across existing codebases using Claude Code, Anthropic's command line coding tool, powered by Claude Sonnet 4.0. The story says this led to more robust and reliable software. It also reports a third effect: the streamlined workflow resulted in more reliable commits through better solution documentation.